**Applying company-wide Claude Code rules through a dev container**

*I'm new to running platform tooling for our team. Everyone uses the same dev container. Is that a sensible place to set Claude Code policy, and where does the policy go?*

It's a convenient spot, because every engineer's machine runs the same image and the same configuration. On Linux, Claude Code looks for a managed settings file, meaning organization policy, at `/etc/claude-code/managed-settings.json`. It applies that file at the highest precedence in its settings hierarchy.

Placing the file there from your Dockerfile puts the policy in every engineer's container. One limit applies: the Dockerfile lives in the repository, so anyone with write access can edit or delete that step. Server-managed settings keep policy out of the repository.